Two update requests from a solar installer's backend come back with a 400 error in the same week. The first changed a tool option on the weekly quote-drafting job. The second pointed a different recurring job at a new agent. Both request bodies were well formed.

One check can explain both failures. These jobs are scheduled deployments, the Claude Managed Agents feature (beta) that starts agent sessions on a cron schedule. A deployment's `async_tools` field, when set to `{"type": "enabled"}`, runs its sessions with async tools. The Claude API checks the agent's models at two moments: when async tools are turned on, and when the deployment's agent is changed while they're on. If a model doesn't support async tools, the request gets a 400 error.

The developer can use an agent whose models support them, or set `async_tools` to `{"type": "disabled"}` before switching agents.